**My bot ignores most messages in a channel I enabled with the Claude Code Discord plugin. Can it handle everything, or respond only to certain people?**

Both are possible. An enabled guild (server) channel defaults to `requireMention: true`, which makes the bot respond only when it is @mentioned or replied to. Two flags on `/discord:access group add` change the behavior:

```
/discord:access group add 846209781206941736 --no-mention
/discord:access group add 846209781206941736 --allow 184695080709324800,221773638772129792
```

With `--no-mention`, the bot processes every message in the channel. With `--allow id1,id2`, only the listed members can trigger it. The number after `add` is the channel's snowflake (its numeric Discord ID), and the `--allow` values are user snowflakes separated by commas.